**Unit tests in Python that pin down Claude Mythos 5 constants**

Model IDs and prices stored in application code are easy to mistype. The plain Python below holds the Claude Mythos 5 values and checks them without calling any API.

```python
MODEL_IDS = {
    "claude_api": "claude-mythos-5",
    "bedrock": "anthropic.claude-mythos-5",
    "foundry": "claude-mythos-5",
    "google_cloud_google_managed": "claude-mythos-5",
    "google_cloud_anthropic_managed": "claude-mythos-5",
}
INPUT_USD_PER_MTOK = 10
OUTPUT_USD_PER_MTOK = 50
DEFAULT_EFFORT = "high"

def cost(input_mtok, output_mtok, batch=False):
    total = input_mtok * INPUT_USD_PER_MTOK + output_mtok * OUTPUT_USD_PER_MTOK
    return total / 2 if batch else total

def test_only_bedrock_has_a_prefix():
    prefixed = [p for p, m in MODEL_IDS.items() if m.startswith("anthropic.")]
    assert prefixed == ["bedrock"]

def test_batch_halves_both_directions():
    assert cost(3, 1) == 80
    assert cost(3, 1, batch=True) == 40
```

The dictionary keys are the application's own labels. The first test captures the one irregular ID: Amazon Bedrock expects the `anthropic.` prefix, whereas the Claude API, Microsoft Foundry and both variants of Claude Models on Google Cloud (Google managed and Anthropic managed) take the bare `claude-mythos-5`.

The second test checks base pricing. Three million input tokens at $10 each plus one million output tokens at $50 come to $80, and the Batch API's 50% discount, which covers input and output alike, brings that to $40.

`DEFAULT_EFFORT` records what the effort parameter defaults to for Claude Mythos 5 on the Claude API. The model's adaptive thinking is always on, meaning that it decides for itself how much to think, and effort is the control that steers the decision.

Passing tests confirm the strings, not access. `claude-mythos-5` works only for organizations verified through one of Anthropic's verification programs.